**Connectivity across any deployment or network**

Services often go online through several tools and platforms, deployed in different places and on different networks. Managing the connectivity between them, whatever the deployment location or network, is the role that one Claude marketplace listing claims for its product. The same listing says the product routes traffic to apps, APIs and AI models and secures that traffic. It calls itself developer infrastructure, and its name is ngrok.